**Our repo's `.claude/settings.json` has `allowWrite` entries for the Claude Code sandbox. They work for me but seem ignored on company-managed laptops. Aren't the lists always combined?**

Normally they are: Claude Code merges `sandbox.filesystem.allowWrite` entries from the settings files the session loads, then adds the paths from `Edit(...)` allow rules that apply to the sandbox. A stricter setting can cause it to disregard the repository's entries, though.

One example is `permissions.blockReadsOutsideWorkingDirectories` when it covers sandboxed commands, which makes Claude Code skip the repository's `Edit(...)` rule paths as well. Another is certain keys, or a read deny such as a `denyRead` entry, placed in managed settings or passed with `--settings`. Look for those on the affected machines.